**My user profile update keeps returning `400`. What in the body should I check first?**

Check two things in your `POST /v1/user_profiles/{id}` request on Claude Platform. First, look for `null` in any field under `external_user_details`. Those values can be replaced with new ones but never cleared, so the API rejects `null`. Second, look for `enforcement_status` or `enforcement_actions`. Anthropic sets both, and including either one gets a `400` on an update and on a create request too. The update touches only the fields you send, so there is no need to echo back the full profile. Send just what changed and leave the rest out.